Return handling comes up in perhaps one chat out of ten at a lighting store, while rules about quoting prices matter almost constantly. The developer has been treating both kinds of guidance identically and suspects that is wrong.

The shopping agent in Claude for commerce, an open-source reference blueprint, sorts instructions by how often they are needed. Rules required on most turns go in the system prompt: grounding, cart and checkout semantics, and presentation. The rest is packaged as five skills that load on demand:

1. search and discovery
2. purchase research
3. planning toward a goal
4. customer care
5. memory and personalization

Applied to the lighting store, the rule about stating prices only from tool results is grounding, so it sits in the system prompt. Guidance for a shopper with a broken lamp fits customer care, a skill loaded when needed.